# Design Note: Placing Cache Breakpoints in a Tool-Using Chat Assistant on the Claude API

**Context.** Our assistant sends three tool definitions, a system prompt and a growing conversation with every Claude API call. We want prompt caching, which reuses Claude's earlier processing, to cover as much of each request as it can. A cache breakpoint is a block with `cache_control` set to `{"type": "ephemeral"}`, and it marks the end of a cached portion.

**Principle.** Effective caching starts by sorting the request into parts that stay constant across calls and parts that vary. Breakpoints should then be positioned for the most reuse and the fewest invalidations.

**Ordering.** Claude handles a request's components in a set sequence: tools come first, the system prompt second, and messages last. Our breakpoints follow that sequence.

**Budget.** A single request allows at most four breakpoints. Using more than one lets different portions stay cached when different parts of the request change.

**Placement.**

1. *The last tool definition (Tool 3).* Tool definitions rarely change between requests.
2. *The system prompt block.* It is equally stable. Together with the tools, it is often where caching delivers the largest gain, and marking both caches both.
3. *A message partway through the conversation history.* Caching reaches across messages of different types, so a breakpoint on a later message brings every earlier user and assistant message into the cached content. This holds the conversation's whole context up to that point.

That plan uses three of the four available breakpoints and leaves one spare.